Noor's desktop agent takes screenshots but never clicks, although her click handler compiles without complaint. By habit from front-end work, she assigned that handler to a class field as an arrow function.

In the Anthropic TypeScript SDK, a driver for the beta computer toolset extends `BetaAbstractComputerToolset20260801`, and any tool that the subclass does not override is sent to the API as `enabled: false`. An arrow-function field gets the same treatment: TypeScript accepts it, but the SDK does not detect it, so the tool is reported as disabled. Tools must be written as methods:

```ts
protected override async left_click(ctx: BetaToolsetCallContext, input: BetaComputerLeftClickInput) {
  await this.backend.click(input.coordinate, input.text);
}
```

`this.backend` is her connection to the desktop. The same rule is useful on purpose: if her backend has no middle button, leaving `middle_click` without an override sends it as `enabled: false`.